Ravi, a freelance web developer, has installed the packages for his first Model Context Protocol (MCP) project and is staring at a nearly empty `src/index.ts`. He knows which tools he wants, but he has nothing to attach them to yet.

The starting point in the TypeScript MCP SDK (2.0.0 or higher, on Node.js 24 or higher) is a server instance, created with `new McpServer()` and given a name and a version. The official weather server example does this inside a `buildServer()` function, which also registers both tools on the instance:

```typescript
import { McpServer } from "@modelcontextprotocol/server";

function buildServer(): McpServer {
  const server = new McpServer({
    name: "weather",
    version: "1.0.0",
  });

  // server.registerTool("get_alerts", ...);
  // server.registerTool("get_forecast", ...);

  return server;
}
```

Ravi swaps in his own `name` and `version`, then puts one `server.registerTool()` call per tool below the constructor. The function's return type is `McpServer`.